The decision email for Enterprise Frontier Safeguards (EFS, beta) is how Anthropic reports the result of an application. On Claude Platform on AWS and Claude Models on Google Cloud (Anthropic managed), that message might not reach you, so look at the Verification Portal too. The wait has a practical use for companies that plan to accept the EFS terms: the program requirements can take time to meet, and preparation can start before the decision arrives.